Two Claude structured outputs requests can use an identical large JSON output schema, and the later one may still see added delay before Claude starts. Work done on the schema earlier can be repeated even when nothing changed. It also follows every modification, down to rewording a `description`. This step, which the API carries out ahead of running Claude, is schema compilation. Claude 5.5 and earlier models differ on some rules.